A newsroom's data desk is writing a lookup table so that reporters get a helpful message whenever Claude's sandbox work breaks, and the developer needs the complete list of cases. Claude's code execution tool defines six error codes across its two sub-tools, `bash_code_execution` for shell commands and `text_editor_code_execution` for files. Four can come from either one:

- `unavailable`
- `execution_time_exceeded`
- `invalid_tool_input`
- `too_many_requests`

The remaining two are specific. Only bash returns `output_file_too_large`, which means the command's output exceeded the maximum size. Only the text editor returns `file_not_found`, which occurs on a view or edit of a file that doesn't exist. The lookup table therefore has six rows, each sub-tool can produce five of them, and the key is the `error_code` field.